Claude Models on Google Cloud (Google managed) accepts requests that are almost the same as Messages API requests. Two main things differ: the way the model is named and the way the version is passed. On this offering the Agent Platform endpoint URL names the model, so the body of a cURL request has no `model` field.